**As I understand it, an agent in Claude Managed Agents has to sit frozen until a slow tool call returns. Is that just how it is?**

It doesn't have to be. Claude Managed Agents offers async tools, which let the agent carry on while its tool calls are still running. During that time the agent can do two things: continue with its work, and respond to messages that you send it.

Suppose that a tool call runs a long test suite. With async tools in Claude Managed Agents, the agent can move ahead on another part of the task, or answer your question about progress, while the tests are still going.